# How to connect an existing Java service to Claude through the tool runner

Suppose a Java application already has a `WeatherService` class, and Claude Opus 5.6 should be able to call it. The Java SDK's beta tool runner, which executes tool calls and manages the request/response cycle, handles this in three steps. The example assumes a `GetWeather` input class with public `String` fields named `location` and `unit`.

**Step 1: capture the service.** The function in a `BetaRunnableTool` is a lambda, so it can use objects that the application has already built. A database client or an API wrapper works the same way as this weather service.

**Step 2: wrap the result.** The lambda returns a `BetaToolResultBlockParam.Content`. Text goes through `BetaToolResultBlockParam.Content.ofString(...)`. A number has to become a string first, for example with `String.valueOf(input.a + input.b)` in an addition tool.

**Step 3: build and iterate the runner.** Import `MessageCreateParams` from the beta package, `com.anthropic.models.beta.messages`, and register each tool with `addTool`.

```java
AnthropicClient client = AnthropicOkHttpClient.fromEnv();
WeatherService weatherService = new WeatherService();

BetaRunnableTool getWeather = BetaRunnableTool.of(
    GetWeather.class,
    input -> BetaToolResultBlockParam.Content.ofString(
        weatherService.currentWeather(input.location, input.unit)));

BetaToolRunner runner = client.beta()
    .messages()
    .toolRunner(MessageCreateParams.builder()
        .model(Model.CLAUDE_OPUS_5_6)
        .maxTokens(1024)
        .addUserMessage("What's the weather like in Paris?")
        .addTool(getWeather)
        .build());

for (BetaMessage message : runner) {
    IO.println(message);
}
```

`BetaToolRunner` is iterable, so an enhanced `for` loop over `BetaMessage` values drives the conversation and prints each message from Claude. A second tool would need one more builder call, such as `.addTool(calculateSum)`.